Bedrock and Vertex AI sessions in Claude Code 2.1.285 were improved to switch to an older available model of the same tier, instead of failing, when an admin removes access to the default model. Session titles and summaries fall back along with it. Start-up model checks on Bedrock and Vertex also changed: models that the account cannot use are remembered for up to a day instead of being re-checked on every launch.